# Help desk script: "Where did my Claude for Government conversations go?"

**Caller:** I can't open Claude for Government in my browser the way I used to.

**Agent:** Claude for Government Web, the web app, has been retired, so it no longer opens for anyone. You'll use the Claude Desktop app now. Install it if IT hasn't already put it on your device, then choose **Sign in with your organization**.

**Caller:** And my old conversations?

**Agent:** You can still copy them. The Claude for Government Web import brings your own conversations and projects into Claude Desktop. Your Claude Desktop needs to be up to date before you run it.

**Caller:** Could you do it for me?

**Agent:** Each user runs the import themselves, so this step is yours.

**Caller:** Do I have to?

**Agent:** No, the import is optional. Getting the app and signing in with your organization are the steps everyone takes.

**Caller:** My team shared a project in the web app. Will my colleagues see it after I import?

**Agent:** They won't see it through your import. In Claude Desktop connected to Claude for Government, conversations, projects, and files are stored on each user's device, which means projects aren't shared between people. What you import is kept on your device, and each colleague imports their own conversations and projects separately.